**Q: Before I rely on the "Address details" tab from the TRES third-party contacts export, where do its values actually come from?**

The tab, produced by the `tres-export-3rd-party-contacts` skill in the TRES Finance plugin for Claude Code, mixes fetched, inferred and calculated values. Inflow Txs, Outflow Txs, Inflow USD and Outflow USD come from the results of `accountTxsSummary`, the GraphQL query behind the "Unidentified Addresses" tab in the TRES UI. Total USD is calculated as the inflow fiat value plus the outflow fiat value. Network is inferred from the format of the address, because the API returns no network field. That inference is a best-effort heuristic: an address labeled "EVM" could belong to Ethereum, Polygon, Arbitrum or any other EVM-compatible chain.